Someone building an MCP transport over TCP or Unix domain sockets has no need to invent a message framing. For any reliable bidirectional byte stream, Model Context Protocol revision 2026-07-28 recommends (SHOULD) sending JSON-RPC messages separated by newlines. That format is the stdio framing. It transfers to other byte streams because process lifecycle is the only part of the stdio binding tied to standard streams.